**`HeaderMismatch` for `Mcp-Param-*` headers in MCP Events**

`HeaderMismatch` (`-32020`) is the error a server returns, with HTTP status `400 Bad Request`, when `Mcp-Param-*` headers disagree with the request body. In the MCP Events extension proposal (SEP-3415, created 2026-10-05), these Streamable HTTP headers mirror subscription arguments annotated with `x-mcp-header`, and servers validate them by the transport's server validation rules. A client that receives the error SHOULD call `events/list` again and retry, sending the headers that the event type's current `inputSchema` calls for.